**The `voyageai` workflow in Python: install, construct, embed**

The `voyageai` package turns text into Voyage AI embeddings, which are numeric vectors for measuring semantic similarity, in three moves. Installation comes first, and a model API key from MongoDB Atlas requires version 0.3.7 or later:

```bash
pip install -U voyageai
```

Next come the client object and the call itself:

```python
import voyageai

vo = voyageai.Client()
texts = ["Sample text 1", "Sample text 2"]
result = vo.embed(texts, model="voyage-4", input_type="document")
```

`texts` is a list of strings, and the client reads its key from the `VOYAGE_API_KEY` environment variable. Beyond `model` and `input_type`, `embed()` takes a few other arguments.